**How far to trust a channel's `updated_at`**

`updated_at` advances on a Slack channel in the Claude Tag API when a setting changes in any of three places: the API, claude.ai or Slack. It's an imperfect signal in both directions. It can move for a change that no response shows, and it might stay put when a person changes the reply mode of a channel shared across workspaces of a Slack Enterprise Grid. A later value tells you to read the channel again and doesn't prove that a setting changed. The API is in beta, for Claude Enterprise organizations only.